People who track projects, tasks, approvals, resources and customer work in Hive and want to manage that work from Claude can use a plugin built for the purpose. The Claude marketplace carries it under the name Hive, and its page is claude.com/marketplace/plugins/hive, which offers an "Add to Claude" link for installing it.